A `UserPromptSubmit` hook callback in the Claude Agent SDK for Python is an async function with three parameters: `input_data`, `tool_use_id` and `context`. It reads the prompt from `input_data["prompt"]`. Returning `{}` allows the prompt, and returning `{"decision": "block", "reason": "..."}` blocks it. Every hook type shares this signature, so `tool_use_id` is present even though its value is `None` for this hook. As of March 9, 2026, the reason did not surface in `ResultMessage.result`.

```python
async def has_dollar_amount_hook(input_data, tool_use_id, context):
    if re.search(r"\$\d+", input_data["prompt"]):
        return {}
    return {"decision": "block", "reason": "I need a dollar amount to process this."}
```